**Q: If a remote server shows up in the MCP Registry, that means the registry confirmed the publisher owns the endpoint it points to, right?**

It does not. What the MCP Registry (currently in preview) checks is the namespace in the `name` field of `server.json`, the metadata file a publisher submits for a Model Context Protocol server. For a name like `io.github.my-username/weather`, the registry verifies that the publisher controls the `io.github.my-username` namespace.

Control of the remote URL, such as `https://weather.example.com/mcp` in a `remotes` entry, is not verified. This is true whichever authentication method the publisher used. A listing therefore tells you who controls the namespace, not who controls the endpoint.